**I've always assumed a Claude API response holds exactly one piece of text. After I added tools, my parsing code started getting more than one item back. Is something broken?**

Nothing is broken, but the assumption only holds for simple text-only replies. Once you pass a `tools` parameter to the Claude API and Claude decides to use one of those tools, the API returns an assistant message whose `content` list holds multiple blocks. A block is one item in that list, and the blocks can carry both text and tool usage information.

Your code should therefore treat `response.content` in the Python SDK as a list that may contain several entries rather than a lone text block. The multi-block shape shows up when Claude chooses to call a tool, so parsing written for plain text responses needs to account for it.